# Why "no extra cost" does not mean "safe" in Claude API latency work

Latency optimization on the Claude API means shortening the time an application waits for a completed task. The individual changes that do this, often called levers, include caching, streaming, shorter prompts and limits. Some levers raise the bill and others leave it unchanged.

A lever of the second kind "adds no cost", and that phrase is a statement about dollars only. It says nothing about answers. A change that costs no extra money can still alter what the model returns, so it is not automatically free or safe. This holds for caching, streaming and limits too, because every workload differs. Only the project's eval, the set of tasks used to score output quality, can show that the answers held.

Until that check has run, the wording matters. The strongest accurate label for an unverified change is "least likely to change the answers". The label should be paired with the check that would confirm it, for example: "run the current setup and the changed one on the project's eval and compare quality."

Cost also shapes how results are presented. When a faster but more expensive configuration has been measured, reporting it alone is a known pitfall called leading with the paid lever. The reader cannot see what the other changes contributed, because their effect is folded into the paid result. The remedy is to place the best result at no more than today's cost beside the best result within the cost limit.

Anthropic publishes a cookbook on the subject, titled "Latency optimization on the Claude API", at https://platform.claude.com/cookbook/latency-optimization-latency-optimization.